An email arrives at a chain of veterinary clinics from the company that makes its appointment software. The message asks the chain to apply to Anthropic for one of its enterprise programs. The chain's lone developer finds Anthropic's standard application and is about to start filling it in.

The program is Enterprise Frontier Safeguards (EFS), which is in beta on Claude Platform. Only companies that Anthropic approves can turn it on, so the chain does need to apply. The standard application is the wrong route here, however. When a software vendor is the one asking, the company follows a separate process called "Apply from a vendor's link" instead. The developer should set the standard application aside and use that vendor-link process.